**One customer company has two user profiles in our product. Can both link the same Claude organization to our OAuth app?**

Once the organization is linked to your app through one user profile, an attempt through a different profile returns `user_profile_already_linked`. Claude Platform OAuth (beta) also returns it in the reverse case, when the user profile is already linked to your app through a different organization.

It's the only redirect error that isn't a standard OAuth 2.0 (RFC 6749) error, so handle it explicitly in your callback. Handle it at the code exchange as well: the token endpoint returns `user_profile_already_linked` when the profile or the organization was linked another way between the customer's approval and your exchange of the code.